**Our proxy answered one webhook with a 301 after a path change, and deliveries stopped completely. After a single response?**

Yes. A Claude Managed Agents webhook endpoint (beta) is set to `disabled` on the first `3xx` response, because redirects are never followed. That delivery isn't retried, and the endpoint's `disabled_reason` reads:

```
auto-disabled: endpoint URL returned a redirect (3xx)
```

If the receiver has really moved, handle it this way:

1. Add a new endpoint with the new URL and the same event types.
2. Delete the old endpoint.
3. Update `ANTHROPIC_WEBHOOK_SIGNING_KEY`, since the new endpoint has its own signing secret.

If the redirect was a mistake, remove it and re-enable the endpoint in the Claude Console. Events emitted while it was disabled aren't replayed.